A deal associate has two hundred contracts from a company her client wants to buy, and the partner wants to see, side by side, which ones contain change-of-control, assignment and MAC clauses. A memo per contract would be unreadable; she needs a spreadsheet.

The `tabular-review` skill in the `corporate-legal` plugin, part of Anthropic's `anthropics/claude-for-legal` GitHub repository, is made for this job. It produces a table with one row for each document and one column for each data point, and every cell is cited back to the words in the document it came from. M&A diligence is what it was built for, but the skill applies to any batch review that should end in a spreadsheet. A vendor contract audit or a lease portfolio review fits the same shape.